**What happens in the Claude SDK tool runner if the model's output breaks my schema?**

Such a mismatch is rare but possible. On models later than Claude 5.5, the response can report it through the stop reason `schema_enforcement_failed`. The tool runner, the beta SDK helper that loops over tool calls for you, exits its loop when it reaches that stop reason. The exception is when your code changes the runner's messages during that same turn.

Plan for a second failure path as well. If the request uses a JSON output format, the runner can raise a parse error instead of exiting at the stop reason, so code that requests JSON output should be ready to handle that error.